### Can I parse "APPROVED" out of a tool's text and store it?

"I keep an approvals table for my Claude agent, which uses async tools on the Messages API. To fill it, I scan the ticket text that my `read_ticket` tool returns for the word APPROVED. Good enough?"

That table wouldn't protect you. With async tools, where a slow call gets a `status: "running"` result first and its outcome later, your application should consult its own records before it allows a risky call. Those records should be filled by the approver or the checking system itself. Ticket text is something that a tool passes on, and an outsider may be able to influence it. Values that Claude sends don't qualify either. Have the approver or the checking system write to the table directly.